**Q: To tick a checkbox in the anthropics/skills pdf skill's `field_values.json`, I just set `value` to `true`, yes?**

No. The skill says to set `value` to that field's `checked_value`, a property that `extract_form_field_info.py` reports for each checkbox in a fillable PDF. The example in the skill's FORMS.md uses "/On":

```
{
  "field_id": "Checkbox12",
  "description": "Checkbox to be checked if the user is 18 or over",
  "page": 1,
  "value": "/On"
}
```

Radio button groups work along the same lines. The extraction script gives each group a `radio_options` list, and the group is set by using one of the `value` entries from that list.